An internal communications specialist at an insurance company must write one message telling all of engineering about a new coding agent. She is not a developer and does not know what such a message should contain or in what order.

The standard announcement in the Claude Code communications kit is built for an org-wide rollout and comes in email and Slack/Teams formats. It does four jobs. It explains what Claude Code is: an AI coding agent that reads the actual codebase and works through tasks end-to-end. It gets readers running in two minutes, by downloading Claude Desktop, signing in with the company account and opening the Code tab, or by using the terminal installer. It hands them one concrete task to try. It answers "where does my code go?" before anyone has to ask. The text is draft copy, so she rewrites it and fills the bracketed placeholders before sending.